**The `resources/read` request in MCP 2026-07-28**

`resources/read` is the JSON-RPC request with which an AI application reads a resource from a Model Context Protocol (MCP) server. In protocol version 2026-07-28, `params` holds the resource's `uri` and a `_meta` object:

```json
{
  "jsonrpc": "2.0",
  "id": 2,
  "method": "resources/read",
  "params": {
    "uri": "calendar://events/2027-06",
    "_meta": {
      "io.modelcontextprotocol/protocolVersion": "2026-07-28",
      "io.modelcontextprotocol/clientInfo": {
        "name": "example-client",
        "version": "1.0.0"
      },
      "io.modelcontextprotocol/clientCapabilities": {
        "elicitation": {}
      }
    }
  }
}
```

The three `_meta` keys carry the protocol version, the client's name and version, and the client's capabilities.